**Adaptive reasoning on third-party providers**

Adaptive reasoning makes thinking optional on each step, so the model can answer routine prompts faster and think more deeply where that helps. In Claude Code on third-party providers such as Amazon Bedrock and Microsoft Foundry, a model with adaptive reasoning may still think even after you turn thinking off. The way to reduce thinking on those providers is to lower the effort level.